**I'd rather not click around a web UI. Does the Ultralytics YOLO plugin for Claude help with running Ultralytics Platform from scripts?**

It does, through its platform-cli skill. That skill in the Ultralytics YOLO plugin is meant for operating Ultralytics Platform from a terminal, a script or app code. One route is the `ul cloud` CLI, whose commands follow this pattern:

```
ul cloud RESOURCE OPERATION key=value
```

A command names a resource, then an operation, and then passes arguments in `key=value` form. The other route is the Python SDK, which is published on PyPI as the package `ultralytics-platform`.